**Q: If I import a server's MCP Registry `server.json` into the MCP Inspector, can I see what it will execute before it gets saved?**

You can. A `server.json` import through **Add Servers** in the MCP Inspector shows a launch preview before anything is saved. The preview lists the exact command that the Inspector will run and the value of every environment variable that it sets.

Some variables change what the command runs; `NODE_OPTIONS` and `npm_config_registry` are two examples. The Inspector flags such variables as runtime control, and you must confirm them before the server can be added.